**Git is signed in on the machine, so I expected clones to just work. Does a Claude Code self-hosted runner behind our self-hosted Agent Proxy use that sign-in?**

In the ordinary case it doesn't. Behind a self-hosted Agent Proxy, the runner's HTTPS clone travels through the Agent Proxy without the machine's own git sign-in. Store that credential in a Claude Tag bundle instead.

Two configurations are exceptions: a runner that uses Anthropic-managed git (`--use-anthropic-git-proxy`, for github.com repositories) and a runner that uses a `checkout` lifecycle hook. This rule concerns the runner's own HTTPS clone; the runner's pushes, and the clones and pushes its lifecycle hooks make, are covered separately as runner traffic that skips the Agent Proxy. Self-hosted environments are in public beta on Team and Enterprise plans.